**`.claude/workflows/`**

`.claude/workflows/` is the project directory where a Claude Code dynamic workflow script can be saved for reuse. The script, JavaScript that Claude writes to orchestrate subagents, is a file on disk that can be read and edited. After it is saved in that directory and committed, anyone working in the project, including any agent, can re-run the same orchestration by name.